**Organization settings versus device policy for artifact apps**

The organization settings for Claude artifact apps (beta, Team and Enterprise plans), namely Install as app, App permissions, and Full access to the computer, apply only while that organization is selected in Claude. Device policy (MDM) is the second place to control these apps, and its keys apply to every account on the computer. If the organization settings and device policy differ, the stricter of the two takes effect.